`void-invoice` is a skill in MakeBox's Invoices & Payments for GoHighLevel plugin for Claude. It voids a GoHighLevel invoice that is wrong, doubled or no longer needed. Before doing so, it shows exactly which invoice is affected and what follows from voiding it. Its description says to use it when someone says void, cancel, delete, remove or take back an invoice.